**What does a custom role in Claude actually control?**

*New admin here. Is a "custom role" just a label, or does it change what people can do?*

It changes what they can use. On a Claude Enterprise plan, a custom role is a bundle of permissions, and each permission grants or restricts one capability. Examples include chat, Claude Cowork, unified Claude, Claude Code, and web search. A role also covers the connectors your organization has added, such as Slack or Google Drive. So you might define one role that includes Claude Code for engineers and another that leaves it out. Keep in mind that custom roles apply only to members whose role is set to "Custom."